**Can sessions live in my own backend?**

*We're turning our Claude Agent SDK prototype into a deployed service, and we'd like agent sessions kept on infrastructure that we run. Is that supported, or are we on our own?*

It is supported. The feature to look for is session storage, which lets a Claude Agent SDK agent deployed as a service persist its sessions to your own backend.

A related piece is the session ID, which you can save in order to resume a session later, for example after the agent hits its turn limit. In Python, you can read `session_id` from the `ResultMessage` that ends the loop. In TypeScript, you can capture `session_id` from the `system` message whose subtype is `"init"`.